Two teammates get different results from the same agent, and Farid, who administers their tooling, suspects that they have different releases of a plugin loaded. So far he has asked each person to dig through files on disk and read him a number.

The Claude Agent SDK for TypeScript reports this directly. In version 0.3.214, the `plugins` entries of the `system/init` message began including each plugin's manifest `version`, and so did the `reload_plugins` response. Farid can have the team's app log each entry's `version` when the `system/init` message arrives, and log it again from the response after plugins are reloaded. Comparing the two teammates' logs then shows whether they are running the same plugin versions. Both machines need SDK version 0.3.214 or later for the field to appear.